# Worked example: finishing a Claude Code cloud task on a laptop

Priya started a Claude Code cloud session, a session that runs on cloud infrastructure, to fix a login bug in `acme/webapp`. She now wants to continue in her laptop's terminal, a move called teleporting.

**Getting the command.** At claude.ai/code she opens the session menu and selects **Open in > Terminal (copy command)**. She could instead have typed `/teleport` inside the cloud session, which replies with that session's command in the form `claude --teleport <session-id>`.

**First attempt.** She pastes the command in a directory that holds a checkout of a different repository. Claude Code stops with an error naming the session's repository and her checkout's. Her personal fork of `acme/webapp` would not do either, because teleport needs the same repository, not a fork.

**Second attempt.** She changes to her clone of `acme/webapp`. Its remote uses an SSH host alias, `git@work:acme/webapp.git`, which Claude Code can't parse into a hostname, so it asks her to confirm. The owner and repository name match the session's, and the checkout is accepted.

**Local edits.** Priya has uncommitted changes. Teleport needs a clean git state, so she stashes them when prompted. Committing them beforehand would also have worked. Her CLI is signed in to the claude.ai account that ran the cloud session, which satisfies the account requirement.

```bash
claude --teleport session_01HJKLMNOPQRSTUVWXYZ
```

**Result.** Claude verifies the repository and loads the conversation into her terminal. The session's branch had been pushed to the remote, which is required for `claude --teleport` to bring the branch along with the conversation.